Priya maintains an internal coding assistant. A teammate's checkout behaves differently from hers, so she has been opening settings files side by side and guessing which one wins.

The alpha function `resolveSettings()` in the TypeScript Agent SDK does that merge for her, using the same engine as the Claude Code CLI. It returns a `ResolvedSettings` object with three properties:

- `effective`: the merged `Settings` after all enabled sources are applied in precedence order.
- `provenance`: which source supplied the value of each top-level key in `effective`.
- `sources`: the raw settings per source, as `{ source, settings, path?, policyOrigin? }` entries ordered from lowest to highest precedence.

```typescript
import { resolveSettings } from "@anthropic-ai/claude-agent-sdk";

const { effective, provenance, sources } = await resolveSettings({
  cwd: "/path/to/project",
});
```

The API may change before stabilization. The snapshot can also differ from a live `query()` session: it doesn't execute `policyHelper` or fetch server-managed settings.